Microsoft Dataverse is a connector listed on the claude.com marketplace. A connector of this kind links an AI assistant to an outside system, and this one connects AI assistants such as Claude to Microsoft Dataverse. Once connected, the assistant can query, create, update, delete, and search data held in Dataverse. The listing's short tagline reads "Query, create, update, and search your Dataverse data", and the page offers an "Add to Claude" button.